**Failure modes of the business-pulse skill**

Anthropic's small-business plugin, kept in the anthropics/knowledge-work-plugins repository on GitHub, includes a skill called business-pulse. The skill produces a "pulse," a briefing that a business owner receives on the state of the business, with parts such as Cash and a Watch List. Its reference file `gotchas.md` records four known failure modes, each written as a Good/Bad pair: an unexpected state from QuickBooks, a Gmail auth failure partway through the pulse, asking permission before pulling data, and posting to Slack without explicit confirmation.

The QuickBooks case is a quiet failure. According to `gotchas.md`, QuickBooks can send back empty results, a sync-in-progress state or an auth error with no hard exception thrown. If Claude reads that silence as "no data," the Cash section disappears and the owner is never told. The owner then concludes that the business has no QuickBooks data. In the Bad example, the owner spends 10 minutes reconnecting QuickBooks before realizing that it was connected all along and only in a transient state.

Gmail fails more visibly. The file calls Gmail auth "intermittently flaky" and warns that a raw auth error in the middle of the pulse, or output that simply stops, looks broken and breaks the owner's trust in the skill.

Trust also explains the third failure mode. The skill's core value is doing the work without prompting, and an owner who invoked the pulse has already implicitly approved the data pull. Questions such as "should I check QuickBooks?" or "can I read your emails?" add round trips, defeat the purpose of the skill and erode trust in it as an autonomous assistant, so the skill tells Claude not to ask them.